**New to async tools here. If I cancel a background test run halfway, I don't know whether it passed or failed. How do I tell Claude that honestly?**

Say that the outcome is unknown. In a Claude Messages API loop, you end a stopped async call by adding a `tool_result` block that carries the call's `tool_use_id` and `"status": "failed"`. Begin the content with whatever identifies the work, such as the package under test. In Python:

```python
{
    "type": "tool_result",
    "tool_use_id": tool_use_id,
    "content": "api: This tool call was stopped before it finished. Its outcome is unknown.",
    "status": "failed",
}
```

Here `api` is the package name. The `failed` status ends the call, and the text explains that the work was interrupted, so it doesn't read as a test failure. Store the block in `messages`.